After an intruder was suspected on one of its servers, a ski resort shut down the link that let staff ask Claude about lift maintenance records. The operations lead now wants it back and asks whether the old setup can simply be switched on again.

It can't. In Claude Enterprise that link is an MCP tunnel, the response to a compromise archives it, and archiving is permanent. Service comes back through a new tunnel, which an Owner (Owner or Primary Owner) and the engineer who runs the tunnel stack build together.

They begin with the machines: any cluster or host that could be compromised is rebuilt or replaced. Next, they follow the Helm setup or the Docker Compose setup, with new tokens and a new certificate authority (CA). The connectors are then added again, with new URLs.